`IZoomVideoSDKShareAction::getShareType()` tells an app built on the Zoom Video SDK for Windows what kind of content a share stream carries. According to the screen share subscription guide in the video-sdk skill of the Zoom plugin (anthropics/knowledge-work-plugins), it returns one of two values. `ZoomVideoSDKShareType_Normal` identifies a desktop or window share, and `ZoomVideoSDKShareType_Camera` identifies a camera share, meaning a second camera. The method is called on the share action, the object that represents one specific share stream.

```cpp
ZoomVideoSDKShareType type = pShareAction->getShareType();
```